**Q: Can a hook stop Claude Code from applying an edit to `managed-settings.json`? Mine exits 2 and the setting applied anyway.**

No hook decision can stop it. A change to `managed-settings.json` or a file in `managed-settings.d/` has the source `policy_settings`, and Claude Code ignores any blocking decision that a `ConfigChange` hook makes for that source. The design ensures that enterprise-managed settings always take effect.

Your hook is still useful here. It fires when a managed settings file on the machine changes, so it can log those edits. That applies to files on the machine only: when server-managed settings arrive or refresh, Claude Code doesn't run `ConfigChange` hooks.